A contractor named Tomás is wiring Zoom events into a tutoring company's back end. He wants to keep a copy of every notification Zoom sends during testing, named so he can tell when it came and what kind it was, without interrupting normal handling.

The Node.js webhook replay example in the Zoom plugin's testing and development guide (the plugin is partner-built for Claude and lives in Anthropic's knowledge-work-plugins repository) does this inside the `/webhook` POST route:

```javascript
const fs = require('fs');

app.post('/webhook', (req, res) => {
  const filename = `webhooks/${Date.now()}_${req.body.event}.json`;
  fs.writeFileSync(filename, JSON.stringify(req.body, null, 2));
  
  // Process normally...
});
```

The filename joins a timestamp from `Date.now()` with the event name from `req.body.event`, under `webhooks/`. The request body is written as JSON with `fs.writeFileSync`, and the route then processes the event as usual. The saved files can be replayed later for testing.